While debugging a dog-walking marketplace's chat assistant, a developer opens the notes it keeps between conversations. Next to each dog's walking habits are owners' full names, home addresses and phone numbers.

The notes come from the Claude API memory tool, which lets Claude write files to a `/memories` directory that persist between sessions. Details like these are personally identifiable information (PII), and PII calls for caution with this tool. Data privacy regulations such as GDPR and CCPA should be checked before user data is persisted in memory files.

Because the tool is client-side, the developer controls storage, and the app's own tool handlers are where data gets written. Secrets follow a stricter rule: API keys, passwords and tokens must never be stored there. The reference implementations also lack built-in access control, so a multi-user app needs per-user directories and authentication.